**Runbook: first half of the maintenance window**

Scope: preparing a Kubernetes deployment of self-hosted Claude Managed Agents for `cma-egress`, the proxy between sandboxes and the internet. Work from the top directory of the installed release's archive, with OpenSSL 3.0 or later.

**Beforehand.** On Azure Kubernetes Service, satisfy the AKS requirements for `gateway` mode. Disable node-level DNS on sandbox nodes, since a sandbox that can reach it fails its startup checks. If your own network policies allow cluster DNS, exclude sandboxes from them.

**1. Pause automated sync.** Argo CD or a similar tool can revert your edits and restart what you stop. Re-enable it only after everything runs again and its source matches the deployed state.

**2. Publish the image**, using the variables from your Kubernetes deployment:

```bash
docker buildx build --platform "$PLATFORM" -f kubernetes/egress/Dockerfile -t "$REGISTRY/cma-egress:$TAG" --push .
```

**3. Store the certificate authority.** Generate `egress-ca.crt` and `egress-ca.key` with OpenSSL (EC, P-384, 825 days), then:

```bash
kubectl -n cma create secret tls cma-egress-ca --cert=egress-ca.crt --key=egress-ca.key
kubectl -n cma-server create configmap cma-egress-ca --from-file=ca.crt=egress-ca.crt
```

Put one random value from `openssl rand -hex 32` in a secret named `cma-egress-gateway-key`, under the key `gateway-key`, in both namespaces. Delete `egress-ca.key`, because its holder can pose as any website to your sandboxes.

**4. Clear old sandboxes**, which cannot start their workers after the change. Skip this if no session has ever run. Otherwise copy out needed files first: every session's `/workspace` files, finished sessions included, are deleted permanently.

```bash
kubectl -n cma scale deployment cma-dispatcher --replicas=0
kubectl -n cma delete sandboxwarmpools --all
kubectl -n cma delete sandboxclaims --all
kubectl -n cma delete sandboxes --all   # GKE only
```

Rerun `kubectl -n cma get sandboxes,pods,pvc` until nothing is found.